Marek, a security analyst at a fintech startup, switched off optional telemetry for his company's coding tools. Then he watched a new hire log in and saw requests leave for a Datadog address. He suspects the setting is broken.

The setting is working as designed. In the Enterprise Admin Console he turned on **Block nonessential telemetry**, but Claude Code in the terminal downloads that setting only after the developer has signed in to the organization. The sign-in itself therefore sends some usage metrics even with the setting on.

Those metrics go to two hosts: `api.anthropic.com` and Datadog at `http-intake.logs.us5.datadoghq.com`. When Marek finds these two names in the proxy logs during a Claude Code sign-in, the traffic matches this behavior.